Dele left Claude Code polling a data import at its own pace with `/loop`. The import has finished, and he wants the checking to end cleanly. Reading his transcript, he also wants to tell apart the check-ins that found nothing new.

Both needs map to Boolean fields on the `ScheduleWakeup` tool, which backs the self-paced `/loop` command and whose input type is in the TypeScript Agent SDK. With `noop` set to `true`, the call reports a wake-up where nothing changed, so those are the uneventful check-ins. With `stop` set to `true`, the call cancels the pending wakeup and ends any self-paced `/loop`.

```json
{ "stop": true }
```

That input is complete by itself, because `delaySeconds`, `reason` and `prompt` aren't required when `stop` is `true`. The `stop` field requires Claude Code v2.1.202 or later, so Dele should confirm his version before relying on it.